PDB entries 1BRS, 6DG6, 3MZW and 5GRJ supply the control structures for the Binder Gauntlet sample in Anthropic's life-sciences repository, whose target is human PD-L1. 1BRS is barnase–barstar. 6DG6 is Neoleukin-2/15, a published de novo miniprotein that binds an unrelated human cytokine receptor. 3MZW is an affibody bound to an unrelated human receptor. 5GRJ is PD-L1 with the Fv of a second approved antibody. All four are fetched as `.cif` files into `controls/`.